Claude Code, in Anthropic's description on its product page, does the work while the user acts as architect and orchestrator and sets the direction. The user describes what they want, and Claude Code then plans, writes code, runs tests, and opens pull requests. It can work on several tasks at once, and it can surface decisions the user needs to make so that it can keep going.